**Append-only habits two and three**

Append-only integrations with the Claude API follow three habits that keep thinking valid on models with preserved thinking. The first is returning assistant turns exactly as received. The second says to build `system` and `tools` a single time per conversation and to send that copy with every request. The third says that any update belongs in a new message at the end of the conversation, and that the message then stays where it was put.